A computer science student is building a sign-in page for a course project and wants to try it out on his own laptop before creating any hosted account. The Ory Agent Plugin for Claude Code offers `ory-local-dev` for this situation. The skill runs a local Ory stack for building and testing an authentication application without an Ory Network project. Its marketplace description names the parts of the stack: Kratos handles identity, Keto handles permissions, Hydra handles OAuth2, and a gateway listens on port 4000 (written `:4000`). The student can therefore build and test his app against identity, permissions and OAuth2 services running locally, with the gateway on port 4000, and he does not need an Ory Network project to do so.